One private link at an architecture firm leads to both a drawings index and a materials library. While building an agent in the Claude Console, a developer selects the link and wonders how to point the agent at the drawings index specifically.

The link is an MCP tunnel on Claude Platform, a research preview feature for reaching private Model Context Protocol (MCP) servers. Its proxy, the routing component inside the firm's network, picks the target server by hostname. After a tunnel is selected for a Claude Managed Agents agent, the Console asks for two values. **Subdomain** is the name the proxy routes to one particular MCP server. **Path** is whatever path that upstream server expects.

The developer enters the subdomain mapped to the drawings index and that server's path, then reads the **Resolves to** line, which displays the exact URL.